A network engineer named Sofia pushes the company proxy to Claude Desktop through an MDM profile. She knows that several users entered their own proxy auto-configuration address locally, and worries that it will override hers.

Claude Desktop takes each key that a managed profile sets from the profile alone, and ignores values for that key from any other source. Some keys also make it take related keys from the profile alone, because another source's value for a related key could undo the profile's key. With `egressProxyUrl` in Sofia's profile, Claude Desktop also ignores `egressProxyPacUrl` in the local configuration, which would otherwise take precedence over the profile's proxy. She doesn't need to clean up each user's entry.

This key-by-key handling applies from Claude Desktop 18.19841.0. Earlier versions treated most app-behavior keys, such as update and proxy settings, as one group.